Understanding a dbt project, shipping changes to it, and answering questions from its data faster are the three goals that one Claude marketplace listing sets out for its users. It promises these with full context and less friction, by turning dbt into a native part of the user's AI workflow. The listing making this claim belongs to the dbt plugin for Claude, at claude.com/marketplace/plugins/dbt.